**Q: How do I see when my Claude agent last ran on its timer and when it will run next?**

Retrieve its deployment, the configured instance of the agent, with `GET /v1/deployments/{deployment_id}` in the Claude API's Managed Agents beta. A schedule is optional for a deployment. In a sample response that has one, the `schedule` object looks like this:

```json
"schedule": {
  "expression": "0 9 * * 1-5",
  "timezone": "America/Los_Angeles",
  "type": "cron",
  "last_run_at": "2026-03-16T16:00:09Z",
  "upcoming_runs_at": [
    "2026-03-17T16:00:00Z",
    "2026-03-18T16:00:00Z"
  ]
}
```

`last_run_at` is a single timestamp for the latest run, and `upcoming_runs_at` is an array of timestamps for the coming ones. The `type` is `"cron"`, and the `expression` shown means 9:00 on weekdays, paired with the `timezone` `"America/Los_Angeles"`.